# Line by line: the local worker command for self-hosted Managed Agents

These commands start an experimental worker, the process that runs an agent's tools, against a self-hosted Claude Managed Agents server. Use them in place of the start command that `cma-server-admin bootstrap` prints.

```bash
mkdir -p "$HOME/cma-workspace" "$HOME/.config/cma"
cat > "$HOME/.config/cma/worker.inputrc" <<'EOF'
$include /etc/inputrc
set disable-completion on
EOF
histchars= HISTFILE=/dev/null INPUTRC="$HOME/.config/cma/worker.inputrc" \
  ant beta:worker poll --workdir "$HOME/cma-workspace"
```

**Before the first line.** Open a new shell where `ANTHROPIC_API_KEY` isn't set, which keeps the server API key out of the worker's variables. Run the three `export` lines from the bootstrap output there: `ANTHROPIC_BASE_URL`, `ANTHROPIC_ENVIRONMENT_ID` and `ANTHROPIC_ENVIRONMENT_KEY`.

**`mkdir -p`.** The worker doesn't create its working directory, so this line does. It also creates the folder for the `INPUTRC` file.

**`cat > ... worker.inputrc`.** This file turns off completion in the shell behind the `bash` tool, where completion would otherwise consume every tab character in a command. It lives outside `cma-workspace` because the agent's file tools could rewrite it inside the working directory.

**`histchars=`.** With the empty value, the shell doesn't read `!` as a reference to its command history.

**`HISTFILE=/dev/null`.** The shell neither reads nor writes a history file. Together with the previous two settings, this makes each command run as the agent wrote it.

**`ant beta:worker poll`.** This starts the worker, and the agent's commands can read everything that your user can. On the machine that runs the quickstart stack, the keys in `.env` are within reach even though the variable is unset, so a disposable machine is the better choice. Keep this worker to local experiments only.